The listing for Oracle AI Data Platform Workbench Spark Connectors, a Claude Code plugin, gives two different skill counts. Its short summary speaks of 26 connector skills covering Oracle, OCI, SaaS, JDBC, object storage, streaming, REST, Excel and multi-cloud data sources, "including dedicated DB2 and Azure SQL guidance." Further down the same page, the longer description puts the number at 18 connector skills.